**ZDR yes, HIPAA no: which Claude platform features fall in that gap?**

*My mental model was that HIPAA readiness and zero data retention cover the same feature set. Wrong?*

They differ. In the Claude Messages API, seven platform features are eligible for zero data retention (Legacy ZDR, and Enterprise Frontier Safeguards ZDR, in beta) but not for HIPAA readiness:

- Advisor tool
- Browser use tool
- Thinking titles
- Threshold compaction
- Tool search tool
- Web fetch tool (`web_fetch_20260209` and later only with dynamic filtering turned off)
- Cache diagnostics, rated "Yes (qualified)" because a bounded technical artifact is briefly retained

An organization with HIPAA readiness enabled shouldn't send protected health information (PHI) through them. A successful request doesn't prove coverage, so check the HIPAA Implementation Guide for what your BAA covers.